**How to compare document versions with the Litera connector in Claude**

*Before you start.* The Litera connector for Claude is meant for current Litera customers. Confirm four things:

- You have a Litera Platform account.
- Your tenant administrator has enabled the connector and granted entitlements.
- Onboarding is complete.
- You hold a Practice of Law Pro or Advanced license, which comparisons specifically require.

*Steps.*

1. Upload the versions you want compared. You need at least two, and more than two are accepted.
2. Ask Claude to compare them.
3. Receive the redline, the marked-up record of differences between the versions.
4. Follow the link that comes with it to review the redline in the Litera viewer.

*What does the comparing.* Changes are found by Litera's own comparison engine. Litera's marketplace listing describes it as rules-based and as the product of 30 years of refinement in legal comparison. The listing also says that the engine catches every change, naming text, tables, headers, and footnotes among the elements it covers, "and more."

*Tool names you may see.* The connector's tool list includes one upload tool and two tools with the `compare__` prefix:

```
litera__upload_document
compare__compare_documents
compare__perform_redline_summarization
```

Note that the upload tool carries the `litera__` prefix, while both comparison tools begin with `compare__`.